`errorCode().orElse(null)` in Java, `getErrorCode()` in PHP, `ErrorCode` in C#, `errorCode` in TypeScript and `error_code` in Python read the error code from a Claude API error event, an error sent after a stream has started. An event can have such a code in addition to its `error.type`. With the latest SDKs, compare the result with the code to handle, such as `"enforced_spend_limit_reached"` for the monthly spend cap. Ruby compares with a symbol instead: `:enforced_spend_limit_reached`.